**Is risk detection free? Which model does it use?**

*Self-hosted Claude Managed Agents. I figured the review was bundled with the server.*

It's billed. Risk detection is the feature that reviews your agents' sessions for risky behavior, and its checks are charged to your organization. Each review is a call to Claude Haiku 5.5, made through your inference provider. During a check, your server sends new or changed sessions together with the agent's setup for review, and findings come back to the server. Consult the risk detection pricing information before you turn it on so that you know what the checks will cost.